A cloud architect at an engineering firm uses Claude on Google Cloud's Agent Platform. Before a planning meeting, she wants to see which encryption keys and storage buckets are set for one of the firm's projects, and how things stand in each region.

The Claude API endpoint for this is Get Google-Managed Project Data Controls. It identifies the Google Cloud project by its project number in the path:

```
GET /v1/organizations/providers/google/projects/{project_number}/data_controls
```

The call gets that project's encryption keys and storage buckets for Claude on Google Cloud's Agent Platform, along with each region's status. She replaces `{project_number}` with her project's number and sends the `GET`. Changing a control is a separate operation, Update Google-Managed Project Data Controls, which uses `POST` on the same path.